Prompt caching, the Claude feature that resumes processing from a stored prompt prefix, is available through the Messages API on Amazon Bedrock, Amazon Bedrock (bedrock-runtime), Claude Models on Google Cloud (Google managed), and Microsoft Foundry. On these four platforms its status is available, not beta, and it applies to all models. As with any Messages API use, a developer opts in with the `cache_control` field.